Explaining daily changes in risk is a two-stage job in the design Anthropic described on August 6, 2026. An AI system that retains and recalls information over time first applies its reasoning to help explain the changes. Human risk managers at the investment firm Millennium then validate those findings and enrich them. The AI system in the first stage is Millennium's digital risk analyst, built with Claude.